`code_execution` is the name of the tool that gives Claude a sandbox for Bash commands and file operations, and including it in a request to `/v1/messages` affects how that request's data is handled. Such a request is not eligible for zero data retention, and it is not eligible for HIPAA either. The code runs in a container on the server side, and that container's data is kept for up to 30 days.

```python
tools=[{"type": "code_execution_20250825", "name": "code_execution"}]
```

A Messages API call that carries this Python SDK tool definition falls under both restrictions.